**Turning a Managed Agents demo into a production service**

Example scripts often create an agent and open a session a few lines apart. A production Claude Managed Agents application splits those steps. Request-handling code keeps the session step, calling `client.beta.sessions.create` in Ruby with an agent ID that was stored earlier. The other step moves out into setup and happens once, since agents persist and can be referenced by ID. The call that moves is `agents.create`; the recommended alternative is to define the agent in a version-controlled file synced with the CLI command `ant apply`.